**When a Claude Code policy mod is not in force**

A mod is a plugin that runs code inside Claude Code with the permissions of the user who installed it. An organization can deploy a policy mod through managed settings. Each time another mod is about to load, the policy mod receives an event named `plugin.register` and can refuse that mod. Two kinds of failure weaken this protection, and they differ in scope.

The first affects a single check. When the `plugin.register` hook throws, or runs past its time limit, Claude Code skips the hook. The check fails open, which means the mod under inspection loads as if it had been approved. An administrator can close part of this gap by putting the check in a named function, such as `checkMod`, and chaining a `.catch` handler onto the registration:

```javascript
on('plugin.register', checkMod).catch(async ($, e, next) => { ... })
```

A handler that stops user mods makes the check fail closed, so a user's mod doesn't load when `checkMod` throws. That protection is for thrown errors. Administrators shouldn't rely on the handler when the check exceeds its time limit.

The second failure affects the whole session. Installed mods run in a worker thread, and if that thread crashes three times, Claude Code can unload every mod that isn't built in. The organization's own mods are part of that group, so a session can continue with no policy mod running. The unloaded mods stay off until the user runs `/reload-plugins` or starts a new session.

| Failure | Result |
|---|---|
| Hook throws, no handler | The checked mod loads |
| Hook throws, fail-closed handler | The user's mod doesn't load |
| Hook exceeds its time limit | The hook is skipped, and the handler can't be relied on |
| Worker thread crashes three times | All mods that aren't built in can be unloaded |